**Client-side fallback on Claude Platform: what it is and when it acts**

Client-side fallback is a piece of SDK middleware, meaning code that sits between your call and the network. When a model refuses a request, the middleware retries that request on fallback models that you list yourself. The feature is in beta on the Claude API, Amazon Bedrock (bedrock-runtime included), Claude Platform on AWS, Microsoft Foundry, and Claude Models on Google Cloud in both its Anthropic managed and Google managed forms.

Twelve models are supported:

- Fable: `claude-fable-5-2`, `claude-fable-5-1`, `claude-fable-5`
- Mythos: `claude-mythos-5-2`, `claude-mythos-5-1`, `claude-mythos-5`
- Opus: `claude-opus-5-6`, `claude-opus-5-5`, `claude-opus-5`
- Sonnet: `claude-sonnet-5-6`, `claude-sonnet-5-5`
- Haiku: `claude-haiku-5-5`

Having the middleware on a client does not mean that every call is covered. It handles only calls made through the beta Messages method, for example `client.beta.messages.create`. Any call outside the beta namespace travels through the middleware unchanged, so a refusal on such a call is never retried.

The fallback list also controls whether the middleware runs at all. With no entries in the list, the middleware is off and refusals get no retry, even on the beta method.

These two conditions explain the symptom "the middleware never retries." A developer who sees it should first confirm that the call goes through the beta namespace, then confirm that the list holds at least one model.